**Sharing an account does not share the arrangement**

Organizations under one account can differ in how their Claude data is retained. One may have prompts and responses excluded from storage at rest while another does not, because the arrangement does not automatically extend between them. For each new organization, the Anthropic account team has to enable it. This per-organization behavior describes zero data retention (Legacy ZDR) on Claude Platform on AWS, Claude Models on Google Cloud (Anthropic managed), and the Claude API.